**Q: Field names alone don't help me much. Could someone show actual values for `id`, `display_name`, `line` and `lifecycle` from Claude's model lookup?**

The example response for the Claude API's beta Get a Model endpoint (`GET /v1/models/{model_id}`) describes Claude Opus 5.5. These are the four fields, excerpted from it:

```json
{
  "id": "claude-opus-5-5",
  "display_name": "Claude Opus 5.5",
  "lifecycle": "active",
  "line": "opus"
}
```

The `id` is the lowercase, hyphenated `claude-opus-5-5`, and the `display_name` is written out as "Claude Opus 5.5". The `line` value is `opus`, and `lifecycle` reads `active`. All four are strings in the example.